`user.tool_confirmation` is the Claude Managed Agents event that allows or denies a tool call waiting for approval. The TypeScript reference custom tool loop, which answers an agent's tool calls, treats the first processed confirmation for a call as the decision, no matter who sent it. Another client can therefore approve the call, and so can an earlier run of the same process. Here `call` is the paused tool use event:

```typescript
await client.beta.sessions.events.send(session.id, {
  events: [
    {
      type: "user.tool_confirmation",
      tool_use_id: call.id,
      result: "allow"
    }
  ]
});
```